**Is `--transform` broken on session event lists? I ran it by hand and my field selection was simply ignored.**

It isn't broken. You were most likely looking at `explore`, the interactive terminal UI of the Anthropic CLI (`ant`). When `--format` is omitted at a terminal, list and retrieve commands open `explore`, and so does `stream` in versions before `ant` 2.17.0. On lists and streams, `explore` ignores three flags: `--transform`, `-r` and `--max-items`.

For a list, pass `--format json` and those flags take effect:

```sh
ant beta:sessions:events list --session-id session_01... --max-items 10 --format json
```

Your `--transform` path will apply in the same way once `--format json` is on the command, and it runs against each item in the list.